# An inventory of defaults in the Claude Code Base Action

The Claude Code Base Action runs Claude Code within GitHub Actions workflows under the reference `anthropics/claude-code-base-action@beta`. Knowing what an unset option means helps when reading a workflow file, and the options below fall into three groups.

## Off until enabled

The cloud provider switches each start at `'false'`. A workflow reaches Amazon Bedrock through `use_bedrock`, Google Vertex AI through `use_vertex`, and Microsoft Foundry through `use_foundry`. In all three cases the authentication method is OIDC.

## Empty until filled

Four inputs that affect executables and plugins default to `''`.

- `plugins` takes Claude Code plugin names to install, separated by newlines.
- `plugin_marketplaces` takes plugin marketplace Git URLs to install, in the same newline-separated form.
- `path_to_bun_executable` takes the path to a custom Bun executable.
- `path_to_claude_code_executable` takes the path to a custom Claude Code executable. A slash matters here, because a name without one is searched for on `PATH` and nowhere else.

## Always on

One Claude Code setting is fixed rather than defaulted. The action sets `enableAllProjectMcpServers` to `true` every time, and the stated reason is to ensure that MCP servers work correctly. Claude reads project-level configuration such as `.mcp.json` from the working directory, and the action enforces no trust boundaries on its own, so the caller is responsible for ensuring that this directory is trusted.